An MCP implementation that sends `"thisServer"` or `"allServers"` in `sampling/createMessage` has two ways to migrate: switch the value to `"none"`, or leave the field out.

```
Deprecated:  includeContext: "thisServer"
Deprecated:  includeContext: "allServers"
Use instead: includeContext: "none"
```

Timing depends on Sampling, the Model Context Protocol feature that SEP-2577 deprecates in full: the two values share its schedule and will not outlast it. SEP-2596, created 2026-04-17, recorded this path for the `includeContext` parameter.